**Q: I saw a plugin called "Telegram" in the Claude plugin marketplace. What does it actually do?**

The Telegram plugin in the Claude plugin marketplace is a Telegram channel for Claude Code. Its listing describes it as a messaging bridge, meaning it links the Telegram messaging app with Claude Code. Access control is part of the plugin itself: the listing calls it a "messaging bridge with built-in access control." That control covers pairing, allowlists and policy, and all three are managed through the plugin's `/telegram:access` command.